**`VideoCanvasManager::UpdateLayout()` and its grid size**

`UpdateLayout()` arranges video windows in a grid in the Zoom plugin's Windows Video SDK example. It reads the parent's client area with `GetClientRect` and counts `totalVideos` as the self window, if present, plus the remote windows. A count of zero ends the function early. Columns are `ceil(sqrt(totalVideos))`, rows are `ceil(totalVideos / cols)`, and the area is divided into equal cells.

```cpp
int totalVideos = (m_selfVideoWindow ? 1 : 0) + m_userWindows.size();
if (totalVideos == 0) return;

// Calculate grid dimensions
int cols = (int)ceil(sqrt((double)totalVideos));
int rows = (int)ceil((double)totalVideos / cols);
```